**Which model do agents in a Claude Code dynamic workflow use?**

*Experienced with subagents, new to workflows. If the script names a model for one stage, does that win? And what if our `availableModels` allowlist forbids it?*

Claude Code chooses each workflow agent's model with the same order of precedence it applies to subagents. In that order, a model the script names for a stage is treated as the per-invocation model. An agent with no model assigned by anything else falls back to your session's model.

When an `availableModels` allowlist blocks the model the script asked for, that agent still runs, but on a substituted model. The substitution follows the rules that already govern subagents, so what you know from there carries over to dynamic workflows.